# Decision guide: offering or restricting plugins and MCP servers in Claude Code

Claude Code has separate settings for making extensions available and for limiting them. Choose by goal.

**You want everyone who clones a repository to get the team's plugin marketplace.** Use `extraKnownMarketplaces` and `enabledPlugins` in the committed `.claude/settings.json`:

```json
{
  "extraKnownMarketplaces": {
    "acme-tools": {
      "source": { "source": "github", "repo": "acme-corp/claude-plugins" }
    }
  },
  "enabledPlugins": { "code-formatter@acme-tools": true }
}
```

The marketplace entry becomes active after each person trusts the folder itself. Enabling a plugin does not finish the job when it comes from an external source such as a GitHub repository: every person installs it once.

**You want plugins to come from one marketplace and no other.** Use `strictKnownMarketplaces` in managed settings, which administrators deploy for an organization.

**You want to permit one MCP (Model Context Protocol) server.** Use `allowedMcpServers` in managed settings, and add `allowManagedMcpServersOnly` so that the managed list is the only MCP allowlist that applies.

```json
{
  "strictKnownMarketplaces": [
    { "source": "github", "repo": "acme-corp/approved-plugins" }
  ],
  "allowedMcpServers": [
    { "serverUrl": "https://api.githubcopilot.com/*" }
  ],
  "allowManagedMcpServersOnly": true
}
```

With this file, `acme-corp/approved-plugins` is the sole plugin marketplace and the GitHub MCP server is the sole permitted server.

**You are choosing between matching a server by name or by URL.** The example matches by URL because a user can call any server "github". Consider the consequence before deploying: servers that users add and that don't match the list don't load, and a list made up only of URL entries shuts out every stdio server.